Half of Aiko's colleagues at a shipping insurer missed last week's big gathering of all staff. As the person who compiles the weekly recap, she wants it to cover meetings like that one and to give absentees something to open.

The company newsletter guide in the internal-comms skill, found in Anthropic's anthropics/skills GitHub repository, treats the calendar as a place to gather material. If Claude has calendar access, the guide tells it to check for meetings with large attendee lists, particularly things like All-Hands meetings and big company announcements. It adds that any documents attached to those meetings "are great links to include."

Aiko's recap would therefore carry a bullet about the All-Hands meeting, and if a document was attached to the calendar entry, the bullet would link to it.